# Troubleshooting Create User Profile: beta headers and approvals

These entries cover the Claude API's beta endpoint `POST /v1/user_profiles`, which registers a platform's end customer. Several of its fields depend on the value sent in the `anthropic-beta` header.

**`external_user_details` is not accepted.** Look at the beta header first. This object, where the platform states optional details such as `country` or `reference_id`, is unavailable under the legacy `user-profiles-2026-03-24` and `user-profiles-2026-08-18` headers. Requests on those versions use the top-level `external_id`. On `user-profiles-2026-08-18` they can also use `external_user_onboarded_at`.

**The returned profile has no `enforcement_actions` field.** A missing field differs from an empty one. The array lists the enforcement actions open on the profile, each a `restriction` or a `ban`, and an empty array means none is open. Under `user-profiles-2026-09-04` and earlier beta headers the field is absent altogether, so its absence says nothing about open actions.

**`policy_attestations` cannot be sent.** Two conditions apply: the request must include the `platform-efs-attestation-2026-11-05` beta header, and Anthropic must have approved the platform to send attestations.

**An attestation key is rejected.** Compare it with the attestation keys Anthropic has published, such as `efs_edc_20261119`. Unpublished keys are refused.

**An attestation was not recorded.** Check whether the key's value was `null`, which records nothing.

**It is unclear whether `type: "policy"` is allowed.** That type declares that the platform applied the definition in the key's policy on its own, and it is reserved for platforms Anthropic has approved to do so. All others send `type: "list"`, which declares that the customer was found in a version of the key's eligibility list, together with that version's ID in `eligibility_list_id` (prefixed `elst_`).